Three tickets sit on Marta's board for her team's Model Context Protocol (MCP) server: collect a customer's service credentials, connect the customer's account at an outside provider, and take a payment. She had planned one pop-up form in the client for all three.

A client-rendered form is form mode elicitation, and MCP proposal SEP-1036 (2025-07-22) says it cannot address these sensitive cases. The proposal's URL mode elicitation can: it names gathering sensitive credentials, performing OAuth flows for external third-party authorization, and handling payments as its uses. For each ticket, Marta's server sends an `elicitation/create` request with `mode: "url"`, and the user completes the step at a trusted URL in their browser. The sensitive data is never exposed to the MCP client. Because SEP-1036 is a Final, historical record, she checks the current MCP specification for the binding requirements.